**Q: Which header carries the protocol version when I talk to an MCP server over stdio?**

A: None, because the stdio transport has no header layer. In Model Context Protocol (MCP) specification version 2026-07-28, all request metadata for stdio travels inline in the JSON-RPC message body. The protocol version, the per-request capabilities, and the optional client identity live in `_meta.io.modelcontextprotocol/*` fields, meaning entries in `_meta` whose names begin with `io.modelcontextprotocol/`. The method name and arguments stay where JSON-RPC normally puts them. Each line that your client writes to the server's `stdin` therefore holds both the call and its metadata.